# Memo to an Amazon Bedrock team adding Claude Platform on AWS

**To:** Platform engineering
**Re:** What to know before we subscribe

We use Claude in Amazon Bedrock, where AWS operates the inference stack. Claude Platform on AWS is a different product, operated by Anthropic and reached through our AWS account. Four points affect our plan.

**1. Talk to our representative first.** We hold an Amazon Bedrock private offer. Our Anthropic or AWS account representative needs to hear from us before sign-up so that the discount covers our first request. Discounts begin at acceptance of the private offer, and usage from before that point can't be discounted retroactively.

**2. Expect a new organization.** Sign-up always provisions a new Anthropic organization tied to the AWS account. Any organization the company already has with Anthropic stays separate. That includes a first-party Claude API organization, which can't be converted, and a Claude Enterprise organization procured through AWS Marketplace.

**3. Know who handles content.** Anthropic processes and stores prompts, outputs, and similar content, and it does so on AWS infrastructure. A dated exception applies: for a workspace created before September 18, 2026, 00:00 UTC, Anthropic might process and store that content outside AWS.

**4. Size the first workloads to the rate limits.** The new organization is placed on the Start tier. We should check its limits before moving production traffic, and request higher ones in the Claude Console if our volume calls for them.